"Real and specific" is the standard that a startup problem must meet under the first Idea stage exit criterion in Anthropic's Founder's Playbook. According to the playbook, a founder can claim it only by naming four things: exactly who experiences the problem, how often they encounter it, how severely it affects them, and what they currently do about it.